**"think", "think harder" and "ultrathink" in Claude Code**

"think", "think harder" and "ultrathink" were the words that Claude Code 0.2.44, released on April 2, 2025, gave users for asking Claude to make a plan with thinking mode. The user simply said one of them. A later release, version 0.2.102 on May 5, 2025, improved the reliability of triggering thinking.